# Troubleshooting Claude Science remote control

**I see "Request access" at claude.ai/science.** On Team and Enterprise plans, members may see **Request access** when the organization's **Remote Control** setting is off, which is the default. Owners handle these requests under **Organization settings**, on the **Requests** tab. The setting permits connecting a server or cluster with remote control and, together with **Members' computers**, running code directly on your own computer where supported, with less file protection. It is shared with Claude Code, so a change affects both.

**Setup no longer asks about my Mac's GPU.** On an Apple silicon Mac the question appears once. Press Ctrl+C in the terminal that holds the connection, then run this in a new window:

```bash
rm ~/.claude/state/only-plugins/state/claude-science-mac-gpu.json
```

Reconnect from that window, answer the question, agree to restart Claude Science if asked, and have Claude test GPU access in a new chat. With the GPU on, code can leave the sandbox and do anything you can on the Mac.

**I need the sandbox off, or back on.** This procedure isn't for SSH connections. Disconnect with Ctrl+C, or for a background connection run:

```bash
~/.local/bin/claude remote-control --only-plugins claude-science --stop
```

Next run these two commands on the machine:

```bash
~/.local/bin/claude update
~/.local/bin/claude remote-control --only-plugins claude-science --dangerously-skip-sandbox
```

Accept the warning, sign in with the same Claude account, answer the questions, and connect from **Add compute** in a new chat. Code can now do anything you can there, including deleting files. Going through the steps again without `--dangerously-skip-sandbox` restores the sandbox, though code that already started may keep running. If the command says your admin doesn't allow it, keep the sandbox or ask an Owner.